**Stopping new project sharing in a Claude organization**

An Owner of a Claude Team or Enterprise organization who wants to stop users from sharing classic projects with additional people or groups can do so without removing those already added, since those existing members retain access. The restriction can apply across the organization or, on Enterprise plans, to particular roles. The control is "Share projects", and switching it off has a side effect: "Public projects" gets switched off with it.